Defining tools, resources and prompts with MCP (Model Context Protocol) is taught on Claude Academy in the course "Claude with Amazon Bedrock". Client topics appear there too: MCP clients, implementing a client, accessing resources and using prompts in the client. Project setup and the server inspector each have a lesson as well. A learner finds all of this in the module named "Model Context Protocol".